Chats and skills that vanish from Claude for M365 after a Microsoft 365 update on Windows still exist on disk, in the storage folder that Office was using before the update. Neither the add-in nor support can bring them back into the pane, so the user's route is to ask their IT team to restore the earlier store. One troubleshooting step destroys that chance: the earlier data is deleted if anyone clears the Office add-in cache.